The Enterprise Admin Console is where an admin turns on Design and Slides, Claude's features for making designs and slide decks, for an organization's users of Claude Desktop on third-party (3P). The path is Organization settings > Desktop 3P > Capabilities. There the admin turns on Artifacts first, and after that Design, Slides, or both.